Lena's old load script launched several background processes. When one crashed, the others kept hammering her booking server, and interrupting the script left her with no results at all.

In an MCP Inspector CLI run with `--load-workers`, which spreads one load test over several generator processes, a single stop reaches every worker. There are three cases:

- **A worker stops early.** The CLI stops the remaining workers with the same `stoppedEarly` reason.
- **Lena presses Ctrl+C.** All workers stop, and the CLI still prints the merged summary.
- **A worker fails outright.** Once the rest have stopped, the run exits with that worker's exit code (`load_worker_failed`).

If Lena runs the test from a CI job, the last case means the job sees the failing worker's exit code, and only after the other workers have stopped sending traffic.